Getting a message read immediately while a subagent is busy with a command became possible from that subagent's view in Claude Code 2.1.286: the running command is shifted into the background. A shell command belonging to a skill is likewise backgrounded from that release, where earlier it was ended. Both behaviors belong to send now, the key bound to ctrl+enter.